**I put `Skill(anthropic *)` in my allow rules to stop prompts for skills synced from claude.ai, yet Claude Code still asks about the `pdf` one. Why?**

That skill is named `anthropic-skills:pdf`, inside the reserved `anthropic-skills` namespace, and a prefix outside the namespace doesn't match names inside it. Claude Code compares an allow rule only with the skill's own name and the name in Claude's invocation, so copy the name shown in the `Use skill` prompt.

```text
# Approve the synced pdf skill
Skill(anthropic-skills:pdf)

# Approve every synced skill in that namespace
Skill(anthropic-skills *)
```

Replace your current rule with whichever of these two fits the scope you want.